**`is_error` in a `user.custom_tool_result` that cancels a call**

`is_error` (`isError` in Java and PHP, `IsError` in C# and Go) cancels an allowed custom tool call in Claude Managed Agents (beta) when it is `true` and `content` says why. It is useful after `user.interrupt`, which might leave calls from a workflow run's threads waiting on your client. In Python, where `event` is the `agent.custom_tool_use` event:

```python
client.beta.sessions.events.send(
    session_id,
    events=[
        {
            "type": "user.custom_tool_result",
            "custom_tool_use_id": event.id,
            "is_error": True,
            "content": [{"type": "text", "text": "Canceled: the user interrupted."}],
        },
    ],
)
```

Every waiting call needs an answer. A call that asks for confirmation is canceled by denying it.